**Skipping the rest of a failed browser turn**

Once the second of three browser calls in a turn raises an error, the third must not run, although it still needs an answer. With the browser use tool (`browser_toolset_20260801`) on the Claude API, the first call keeps its normal result, the second reports what went wrong in your words, and the third is marked as an error with a fixed sentence. This Python fragment fills a `tool_result` dictionary for a skipped call:

```python
NOT_EXECUTED = "Not executed: an earlier action in this turn failed."

if failed:
    result["content"] = NOT_EXECUTED
    result["is_error"] = True
```

Stopping at the first failure in this way is the halt rule for batch actions.